While adding a connector for a film studio's asset-library MCP server, an Owner in Claude Enterprise flips a switch and sees the client choice on the form change by itself. She messages the developer to ask whether she broke something.

Nothing is broken. The switch is **Tunnel OAuth configuration**, a connector setting that holds the OAuth URLs for an MCP server reached through an MCP tunnel. When the Owner turns it on, the form selects **Your own OAuth client**.

The setting is used with one of two kinds of client: dynamic client registration or your own OAuth client. If the studio goes with its own client, the developer registers one with the authorization server, sets its callback URL to `https://claude.ai/api/mcp/auth_callback`, and records the client ID. The developer should tell the Owner which of the two kinds the studio intends to use.